Looking over a list of tools in Claude, the owner of a small IT services firm notices that several names come in twos, one about getting ready and one about doing the job. He wants to know which features have such pairs.

In the Enrichley plugin for Claude, which finds and enriches B2B (business-to-business) leads, three features have matching prepare and run tools:

```
# Company Lookalike
enrichley_prepare_company_lookalike_run
enrichley_run_company_lookalike

# People Search
enrichley_prepare_people_search_run
enrichley_run_people_search

# Email Finder
enrichley_prepare_email_finder_run
enrichley_run_email_finder
```

Company Lookalike finds and scores similar companies, People Search finds decision-makers, and Email Finder finds and verifies work emails. Enrichley says the user reviews the quantity and maximum credits, then confirms, before any paid search or enrichment run.